# Pairing session: tracing Claude agents written in Go and Rust

Ines maintains an agent in Go and Marek maintains one in Rust. Both agents use the Anthropic SDK, and neither has used OpenTelemetry before.

**Marek:** What do we gain from this?

**Ines:** The Anthropic SDK can emit an OpenTelemetry span for every request it sends. It can also emit one for every tool use that the SDK's tool runner runs. We view them in an observability platform, nested in our own traces.

**Marek:** Are both of our languages covered?

**Ines:** Yes. Go and Rust have setup instructions, along with Python, TypeScript, C#, Java, PHP and Ruby. The first move is always to get the latest Anthropic SDK. In Go the path includes `/v2`:

```bash
go get github.com/anthropics/anthropic-sdk-go/v2@latest
```

Since my agent has no OpenTelemetry SDK, I also fetch it with a console exporter, which prints spans:

```bash
go get go.opentelemetry.io/otel/sdk go.opentelemetry.io/otel/exporters/stdout/stdouttrace
```

**Marek:** So I run `cargo add anthropic` and do the same?

**Ines:** The Rust command carries a feature flag:

```bash
cargo add anthropic --features opentelemetry-0_33
```

Your agent lacks the OpenTelemetry SDK too, so three crates follow:

```bash
cargo add opentelemetry@0.33 opentelemetry_sdk@0.33 opentelemetry-stdout@0.33
```

**Marek:** Can I drop the `@0.33` suffixes?

**Ines:** Keep them. The OpenTelemetry version has to match the one in the feature's name, and `opentelemetry-0_33` means 0.33.

**Marek:** And if one of us had already been using the OpenTelemetry SDK?

**Ines:** Then the second install command wouldn't apply, because it is meant for applications that don't use it yet.